**New**, used with a Cowork project selected, starts a task on the computer that can use the project's files and local folders, in organizations that deploy Claude Desktop with their own model provider. Four kinds of folder are left out: one on a network drive (on a Mac, on any other disk), one reached through a symbolic link, one that came with an import or was added in an older Claude Desktop version until it is added again, and one that doesn't answer in a second or two. The app tells Claude which folders are missing, unless the first message is a command such as `/compact`.